**Drill-me and explain-to-me compared: two modes of the law-student case-brief skill**

The case-brief skill in the law-student plugin of Anthropic's claude-for-legal repository runs in one of two modes. They differ in opening and tone, and they share the expectation that the student writes the content.

| | Drill-me | Explain-to-me |
|---|---|---|
| Opening | "You've read this case. What's the holding? One sentence." | Walks through each section with structural prompts |
| Tone | Pushes back on thin or wrong statements | Softer, same scaffolded workflow |
| Who writes | The student | The student |

In drill-me mode, a student who cannot state the holding is sent back to reread the case, because the skill treats a brief as a memory aid and not a substitute for reading. After the holding, the student states facts, issue, reasoning and rule in turn.

Explain-to-me mode offers prompts such as "a good holding is one sentence, yes/no + the rule". The skill defines the mode as explaining what a good brief looks like and guiding the student through writing theirs; it does not mean writing the brief for them.

Several behaviors are common to both. The skill tells Claude to ask what the student already took from the reading (facts, issue, holding), supply the blank template in the student's preferred format, ask pointed follow-ups where a section is thin, and flag confused or wrong understandings against what the court actually said. If the student pastes the case text, either mode can place the court's own words, verbatim, into the Facts, Holding and Reasoning slots. The skill counts that as pointing at the source rather than writing for the student.